PayPal's custom MCP server was built by the company's product team to handle data queries and retrieval. According to the PayPal case study on claude.com, it reduced reliance on engineering and data analysts. The study also reported that teams in PayPal's product organization could self-serve their product analysis and dashboard creation through Claude.